**If we submit a huge Message Batch to the Claude API, could its OpenTelemetry spans crowd out the traces for our live traffic?**

The batch spans are the ones dropped first. The Claude API emits an `anthropic.messages.create` span when it processes a request in a Message Batch, so a large batch can send many spans. If your destination can't keep up, the API discards these batch request spans ahead of the spans for your other requests. A big batch may therefore have incomplete traces; each request's outcome is in the batch's results. To avoid the volume altogether, send the batch's create request with a `traceparent` header whose sampled flag is off.